A data scientist has just installed the Endor Labs Agent Kit plugin in Claude Code because a colleague asked him to check his project for security problems. Now he is looking at an empty prompt and does not know what to type.

The plugin's marketplace listing suggests prompts written in ordinary language. Three of them cover his path from setup to a first scan:

```
set up endorctl
install and authenticate with Endor Labs
scan this project for vulnerabilities
```

The first installs and configures endorctl, which is the Endor Labs CLI. The second gets him started with his credentials; the plugin accepts browser-based OAuth or API key credentials. The third runs a security scan on his codebase. The listing presents these as examples to try after the plugin has been installed.